**Q: My books are a mess and I only want a rough quarterly tax number. Why does tax-prep insist on closing them first?**

The tax-prep skill in Anthropic's small-business plugin (GitHub repository anthropics/knowledge-work-plugins) tells Claude not to calculate a tax number off unreconciled books, and it says this rule is "the entire reason this is a chain." The chain has two links. First, `month-end-prep` confirms the books are closed and reconciled. Then `tax-season-organizer` builds the tax materials from those reconciled figures. The skill's stated concern is that an estimate calculated on unreconciled books is a number the owner will send to the IRS. If items remain open, Claude names them and their effect on the number, and an owner who proceeds anyway gets that recorded as a stated assumption.